# Where PR Steward runs

PR Steward pushes commits to GitHub pull requests to address review feedback, and it attempts to fix failing checks and resolve merge conflicts. To build and test code it needs an environment, and several settings in the Claude organization decide which one it gets.

The tool for giving PR Steward a setup script, environment variables, or different network access is an organization-shared environment. On the **Claude Ship** page (Organization settings > Claude Ship), select it as the **Default environment** under **Where it runs**. A repository with different needs can override that choice: open the repository's **Edit** dialog and click **Change** beside **Environment**.

When neither setting has a value, the outcome depends on the organization:

| The organization's default environment | What PR Steward does |
| :- | :- |
| Exists and is not self-hosted | It can use that default |
| Is self-hosted | It needs an explicit selection under **Where it runs** |
| Doesn't exist | It runs in an Anthropic-hosted environment with no setup script and no environment variables |

The middle row needs action. Select either the self-hosted default or another environment for PR Steward. Until someone does, pull requests can receive a comment saying that PR Steward hasn't started.

Selecting a self-hosted environment also affects where instructions must live. There, PR Steward loads no `CLAUDE.md` or rules file from the runner or from the runner's checkout of the pull request, and it doesn't load a managed `CLAUDE.md`. Anything that PR Steward should follow belongs on the repository's default branch.